A farmers market vendor downloads a stall application and discovers that clicking on the blanks does nothing. The page has labels and lines but nowhere to type, and he asks whether Claude has any way to complete it.

The pdf skill in Anthropic's anthropics/skills repository covers this case under "Non-fillable fields" in its FORMS.md file. When a PDF has no fillable form fields, Claude is told to add text annotations, meaning text placed onto the page at chosen coordinates. The skill sets an order for finding those coordinates. Claude first tries to extract them from the PDF's structure, because that method is more accurate. It falls back to visual estimation if needed. The first attempt is this command:

```
python scripts/extract_form_structure.py <input.pdf> form_structure.json
```

The script extracts text labels, lines and checkboxes along with their exact PDF coordinates.